**Q: Quick one: if I run propose-detectors, do the new detectors get committed automatically?**

No. In the propose-detectors process of the fraud-detection skill in Anthropic's anthropics/healthcare repository, a person decides what gets adopted. `PROPOSE-DETECTORS.md` puts it in two sentences: "Human reviews and merges. Nothing auto-commits." The step's output is a set of proposals written to `$FRAUD_OUT_DIR/proposed-detectors.md` and shown to the user. This holds for both kinds of proposal, the deterministic detector stubs (`scripts/dNN-*.js`) and the adjudicate-time checks (markdown text for `checks/<slug>.md`). Even a candidate that passed all five scrutiny gates waits for a human to review and merge it.